**Pre-migration checklist, please: `claude-fable-5-1` to `claude-fable-5-2`. Only the things that can break.**

There are four breaking changes:

1. **Edited history.** The history-editing check, which concerns requests whose earlier turns were changed, is enforced for every account on Claude Fable 5.2.
2. **Thinking blocks.** No model released earlier reads Claude Fable 5.2's thinking blocks, and that includes Claude Fable 5.1.
3. **Computer use.** The earlier `computer_20251124` tool returns a 400 on every platform except Amazon Bedrock. Use `computer_toolset_20260801`.
4. **Advisor tool.** With Claude Fable 5.2 as the executor (the model doing the main work), the only accepted advisors are `claude-fable-5-2` and `claude-mythos-5-2`.

Otherwise the API surface matches Claude Fable 5.1: thinking always on, no prefill, no sampling parameters, and a 400 on forced `tool_choice`.